**Handling errors for RBAC Group creation. Any endpoint-specific codes, and where in the response do I read them?**

One specific code is listed for Create RBAC Group (`POST /v1/organizations/rbac_groups`), the Claude API's beta endpoint for Claude Enterprise organizations: `sandbox_egress_restricted`, which comes with HTTP status 403. Read it from `error.details.error_code` in the response body. Your handler shouldn't stop at that case, because this endpoint, like any Claude API method, can also return the API's general HTTP errors. When a call fails with a 403, inspect `error.details.error_code` to see whether the value is `sandbox_egress_restricted`.